**Where does "Clicked." come from?**

Claude reads "Clicked." after a click even though the Python driver method gave back no value. In the beta computer toolset of the Claude Python SDK, that method has two inputs to act on: a position, either `[x, y]` or `None` for the current cursor location, and an optional held modifier like `"shift"`. Positions are pixels in the image returned as `BetaScreenshotResult(data=data, media_type="image/png")`, with `data` a base64 PNG. The method is `left_click`, shown with `self.display` as your desktop wrapper:

```python
def left_click(
    self, context: BetaToolsetCallContext, input: BetaComputerLeftClickInput
) -> None:
    self.display.click(input.coordinate, input.text)
```